**Worked Example: A Query That Mixes SDK and REST Intent**

Consider the sample decision given in the routing reference of `zoom-general`, a skill in the partner-built Zoom plugin from the anthropics/knowledge-work-plugins repository. The router turns a developer's prompt into a handoff contract, a JSON object naming the skills that should take over.

The sample query shows signals (keyword-detected intent flags) for embedding a meeting, for the REST API and for webhooks. Embedding points toward an SDK skill while the REST signal points toward API work, so the two pull in different directions.

The reference expects such conflicts not to fail hard. A decision is still produced, guardrails stay in force, and the tension is reported as a warning. For SDK and REST together, the warning reads: "mixed SDK + REST intent; keep SDK as primary and use REST only for resource workflows". The SDK skill therefore leads.

In the sample, which is illustrative, the primary skill is `zoom-meeting-sdk` and the chain consists of `zoom-oauth`, `zoom-rest-api` and `zoom-webhooks`. Confidence is 0.9 and `needsClarification` is an empty list.

The `rationale` array documents the outcome in three strings:

```json
"rationale": [
  "primary=zoom-meeting-sdk",
  "signals={\"meetingEmbed\":true,\"restApi\":true,\"webhooks\":true,...}",
  "chained=zoom-oauth,zoom-rest-api,zoom-webhooks"
]
```

The `primary=` string names the chosen skill, the `signals=` string carries the detected signals as JSON, and the `chained=` string lists the accompanying skills separated by commas.